A public-health mapmaker's in-chat widget needs county boundary shapes to draw its map, and packing them into the tool result makes it enormous even though Claude never reads them. The `build-mcp-app` skill's payload-budgeting reference, part of the mcp-server-dev plugin in anthropics/claude-plugins-official, says such assets do not belong in the result. Geometry, image bytes, or any blob that the MCP app widget needs but Claude does not should be served by a separate tool, which the widget calls after it mounts using `app.callServerTool`:

```js
const topo = await app.callServerTool({ name: "get-topojson", arguments: { level } });
```

The main tool result then stays clear of the host's size cap, and the widget fetches the heavy data on its own.